**On Android, I've been assuming `logoff` is all the cleanup the Zoom Contact Center SDK needs. Is that right?**

No, the confirmed pattern has two cleanup calls: `logoff` and `releaseZoomCCService`. That comes from the samples validation summary in the contact-center skill of the partner-built Zoom plugin for Claude, which was checked against references including `android-zccsdk-5.2.0.zip`. The full native Android lifecycle that it confirms for the Zoom Contact Center SDK runs as follows. Initialization happens in `Application.onCreate`. The service's `init` is then called with a `ZoomCCItem`. To put the channel on screen, the app uses `fetchUI`. On cleanup, it calls both `logoff` and `releaseZoomCCService`.